# Worked example: how large can a prompt get under a 90,000-token compaction trigger?

A developer runs long conversations on Claude Haiku 5.5 through the Messages API and wants to avoid its long context prices, which apply to prompts over 100,000 tokens. The tool is compaction at a token threshold: when the prompt reaches a trigger, the conversation is summarized. The default trigger of 150,000 tokens sits above the price boundary and the smallest permitted value is 50,000, so the developer considers 90,000.

**Step 1: determine what is counted.** The trigger is compared with the whole prompt. The system prompt counts, and so do tokens read from the prompt cache and tokens written to it. Anthropic confirmed the system prompt's part using sessions with a 22,000-token system prompt and a 50,000-token trigger.

**Step 2: determine when it fires.** Compaction runs at the first request whose prompt has reached the trigger. That request can already be above the number, so the trigger is not a ceiling on prompt size.

**Step 3: allow for overshoot.** In Anthropic's test, each user turn added 10,000 tokens. The summary was written from the triggering prompt plus 44 tokens, and the total exceeded the trigger by as much as 7,269 tokens. At the 90,000 setting the biggest prompt held 97,269 tokens:

```
97,269 - 90,000  = 7,269 tokens over the trigger
100,000 - 97,269 = 2,731 tokens below the price boundary
```

**Step 4: price both parts.** A compaction produces a summary and a reply, and each is priced according to the size of its own prompt. The summarization prompt therefore has to stay within 100,000 tokens on its own account, and at 97,269 it did.

These margins come from a workload with 10,000-token turns, so the developer should check prompt sizes in the `usage` fields for their own turn sizes.